**Q: Can I tell whether a pause took hold by looking at the session list in the console? I expected every row to say "Paused". This is on self-hosted Claude Managed Agents.**

The session labels won't reliably tell you. The console on your server can list an agent's sessions as **Idle** while the agent itself is labeled **Pausing…** or **Paused**, so an **Idle** row doesn't mean that the pause failed.

Go by the agent's status. With the Python SDK, call `client.beta.agents.retrieve(...)` with the agent's ID, print `agent.to_dict().get("status")`, and repeat until `status.type` is `paused`. That normally takes no more than 30 seconds. Neither the label nor the status proves that every sandbox has ended, so check your containers or pods as well.